"Classroom-ready" is a rule in the output contract of Anthropic's `k12-lesson-plan-creation` skill, stating that the lesson runs on what the teacher already holds. Every item under Materials must be one of three things: a page the package ships, equipment the classroom has, or a sourced resource with its access path stated. That path means the exact title and source, plus a link when one could be confirmed. Anything harder to get stays out of the lesson unless the teacher steered toward it.